**My Python script for Claude Managed Agents hangs after the agent gives its final answer. I only break on `session.status_terminated`. Shouldn't that arrive at the end?**

Your loop has one exit and needs two. `session.status_terminated` always ends the loop, and `session.status_idle` ends it under a condition. When an idle event arrives from `client.beta.sessions.events.stream`, look at `event.stop_reason.type`. The value `"requires_action"` means the session is waiting on your client, so keep reading. Any other value is your signal to stop.

```python
for event in stream:
    if event.type == "session.status_idle":
        if event.stop_reason.type != "requires_action":
            break
    elif event.type == "session.status_terminated":
        break
```

Don't overcorrect by breaking on every idle event. That would leave the loop while the session still needs something from you.